A core-facility analyst wants to show a client lab which regions of their cell map carry shaky predictions, ideally as one colored plot. She has a trained veloVI model, `vae`, which estimates RNA velocity (the likely future state of cells) along with its uncertainty.

In Anthropic's bio-research plugin, the scvi-tools skill's veloVI reference takes three steps once the uncertainty is computed. It saves `velocity_std` as a layer of the AnnData object `adata`, averages it into one number per cell, and colors a UMAP embedding by that number using scanpy (`sc`):

```python
velocity_mean, velocity_std = vae.get_velocity(
    n_samples=100,
    return_mean=True,
    return_numpy=True
)

adata.layers["velocity_uncertainty"] = velocity_std

adata.obs["mean_velocity_uncertainty"] = velocity_std.mean(axis=1)
sc.pl.umap(adata, color="mean_velocity_uncertainty")
```

The full values stay in `velocity_uncertainty`, while the per-cell average in `mean_velocity_uncertainty` is what the client sees on the plot.